# Bug report: access dashboard shows a late time and fails on a valid event

**Component:** internal dashboard for Access Transparency events, which are the `anthropic_access` activities on the Compliance API Activity Feed that record Anthropic personnel viewing covered content.

**Input that reproduces it:**

```json
{
  "id": "activity_013b013744txqZtFHLUaRqLr",
  "type": "anthropic_access",
  "created_at": "2026-06-08T17:12:09.812446Z",
  "accessed_at": "2026-06-08T17:12:06.478035Z",
  "organization_id": "org_0910d9133038914eta7i3vt",
  "actor": { "type": "anthropic_actor", "email_address": null },
  "resource_details": { "type": "message", "id": "msg_1234ABCD" },
  "accessor_department": "Safeguards",
  "reason_code": "safety_review",
  "organization_uuid": "5b236db4-3fb4-4bf3-a560-b5e266038a15",
  "transparency_log_leaf_index": 41
}
```

**Defect 1: the "Viewed at" column reads 17:12:09.** It is bound to `created_at`, the time Anthropic recorded the event. The access happened at 17:12:06, as `accessed_at` states. Both values are RFC 3339 strings, so only the binding changes. Neither value should be labeled as arrival time: an event usually becomes visible shortly after `created_at` but can lag, and the access may be earlier than its appearance in the feed.

**Defect 2: grouping by workspace throws.** This safety-review event has no `workspace_id` or `workspace_uuid`, and it lacks `resource_details.parent` and `user_profile_id` as well. `workspace_id` may be null, and `workspace_uuid` appears only when the access was scoped to a workspace. Rows without a workspace should fall under the organization, which is given as `organization_id` (tagged, `org_...`) and `organization_uuid` (UUID).

**Defect 3: the "Verified" badge spans the whole row.** An inclusion proof from the transparency log (beta) doesn't cover `workspace_uuid`, because that isn't one of the log's leaf fields. The badge logic also has to handle events with no leaf, where `transparency_log_leaf_index` is absent. When present, the integer counts from zero, so 41 here is the forty-second position.